**Putting a moved `.leveldb` store back into Claude for M365**

A `.leveldb` folder among those moved out by undoing a Claude for M365 store swap on Windows means the store can be restored again. Use it, with any moved `.blob` folder, as the earlier store. Then repeat the whole restore procedure: back up and list the stores, find the folder Office uses now, and swap. No step can be skipped, because Office can change its folder after an update. If a moved folder is named exactly `https_pivot.claude.ai_0`, it is a newer-format store that this procedure can't restore, so don't copy it in.